**Three instruments for judging an agent prompt: audit, census, cost measurement**

A team lowering the cost of a Claude-powered agent, with an eval to guard quality, has three ways to examine its prompt. Each answers a different question.

| Instrument | Question it answers |
|---|---|
| Prompt audit | What is wrong or dated in this text? |
| Engagement census | In how many runs does the model actually follow each instruction? |
| Cost measurement | What does the text add to the bill? |

One measured case shows why the first two cannot stand in for the third. The audit flagged an opener that forced plan files, a re-read after every edit and the full test suite after every change. Removing it looked like easy savings, and the point prediction for the cleaned cell (one eval configuration) was a cut of ~32%.

The census sorted the opener's instructions into two kinds. A forced-reasoning ritual was dead text that no run followed. A plan-file instruction was live scaffolding, obeyed in 17 of 20 runs. An obeyed instruction seems a likely cost driver, but the census counts compliance and says nothing about spend.

Measurement overturned the prediction. With both kinds of text deleted, nothing was saved, because turn count and context growth set the cost of each run, and the opener text did not.

Reading that measurement correctly depended on 80% cost intervals registered in advance. Both cleanup cells landed above their interval ceilings, which is a solid miss. They also appeared to cost more than the incumbent, but they fell inside the spread that the incumbent showed across identical-configuration runs measured later, so that apparent increase is noise.